**Catalog blurbs and sorted receipts**

A small software shop maintains two Claude-powered features for clients. For a furniture store, Claude writes descriptions from the product data, and shoppers read them while browsing the catalog. For a bookkeeping app, a user submits a transaction and gets back one category from a list the developer defined, such as "Travel" or "Office supplies."

Claude Platform classifies offerings as promptable or non-promptable by what end customers can do, and both features are typical non-promptable offerings. The reason in each case is fixed output. With product descriptions, the end customer browses a catalog and sees text written from the developer's product data. With expense categorization, the end customer submits a transaction and receives a category from the developer's list. As long as the features work this way, the shop should classify both as non-promptable.